# Troubleshooting a stalled Claude for nonprofits rollout

Each entry pairs a symptom with the recommended practice from the matching rollout phase.

**Staff questions go unanswered.**
Check for the support structure recommended in Foundation, the setup and access phase. There should be an implementation leader who has completed adoption training, plus Slack or Teams channels and office hours with designated ownership. A channel or office hour without a named owner needs one.

**Problems surface late.**
Foundation practice is to acknowledge challenges early and keep communication open.

**Only one department finds Claude useful.**
Review the order of use cases from Activation, the phase for first users and early wins. A horizontal productivity win, one that applies across departments, should come first, with department-specific cases added afterward.

**The pilot went well, but usage isn't spreading.**
Apply the practices of Acceleration, the scaling and integration phase:

- Schedule a use case spotlight every week.
- Share internal success stories regularly.
- Enable the appropriate connectors and capabilities in admin settings.
- Follow activity metrics in the usage analytics dashboard (viewable on Team and Enterprise plans) and through surveys.

**Leadership worries that the rollout is behind schedule.**
Implementation has no "right" timeline. A fast move toward organization-wide adoption and a measured, department-specific approach are both valid ways to introduce Claude.